**Q: Say I allow training on my Claude Pro account. Is it only the messages I type that get used, or more than that?**

It's more than your typed messages. For consumer accounts (Claude Free, Pro, Max, and Claude Code used from them), the chat and coding session data that Anthropic may use to improve its models takes in the entire related conversation. Any content, custom styles or conversation preferences come along with it, as does data collected when you use Claude for Chrome. Raw content from connectors such as Google Drive, including remote and local MCP servers, is outside that scope, although it may be included if it's directly copied into your conversation with Claude.